**Lowercase hostnames and blocked pings for sandboxes**

Lowercase hostnames and blocked pings are the two sandbox networking checks in the upgrade to self-hosted Claude Managed Agents 0.20.0. Sandbox code that goes through the egress gateway should write hostnames in lowercase, or its requests can be refused. The ping check applies to Kubernetes, where some network plugins let pings bypass network policies. Confirm that pings are blocked, because sandboxes might otherwise be able to send data out in them.